**Q: Zoom Meeting SDK for Web, Client View. How do I check whether the browser is compatible?**

A: Call `checkSystemRequirements()` on `ZoomMtg` and read the `browserInfo` field of the object it returns. The browser-support reference in the Zoom plugin for Claude (`partner-built/zoom-plugin` in anthropics/knowledge-work-plugins) shows this code for Client View:

```javascript
// Client View
const requirements = ZoomMtg.checkSystemRequirements();
console.log('Browser compatible:', requirements.browserInfo);
```

This form belongs to Client View, one of the SDK's two views. In the other one, Component View, the method has the same name but is called as `client.checkSystemRequirements()`, and the reference reads different fields from the result: `video`, `audio` and `screen`.